While reading a test run, the developer of a subtitle-timing tool spots web searches that he never asked for. The agent was supposed to adjust timestamps in uploaded caption files, and his config never mentioned the web.

The cause is the default in Claude Managed Agents: declaring `{type: agent_toolset_20260401}` with nothing else enables every tool in the prebuilt toolset, `web_fetch` and `web_search` included. The fix is to list both tools by name and turn each off:

```yaml
type: agent_toolset_20260401
configs: [{name: web_fetch, enabled: false}, {name: web_search, enabled: false}]
```

The environment (the sandbox configuration) is not a dependable substitute. Among its `networking` choices, `limited` is the only one that restricts the web tools, and it restricts them to the hosts in `allowed_hosts`. Writing both entries explicitly avoids any reliance on the API default.